**Installing a community plugin from the Claude Code command line**

To install a community plugin in Claude Code from the GitHub marketplace, a user adds the marketplace and then names the plugin with the `@claude-community` suffix:

```bash
claude plugin marketplace add anthropics/claude-plugins-community
claude plugin install <plugin-name>@claude-community
```

A plugin obtained this way may stop loading, because the marketplace repository is deprecated; claude.ai/plugins is the stated replacement. These commands and that warning both appear in the README of anthropics/claude-plugins-community.